Thirty applications for a front desk job arrived overnight at Priya's veterinary clinic. She would like Claude to skim them first and work out what matters afterward, once she has a feel for the field.

Anthropic's Small Business plugin includes a hiring-screener skill that takes the opposite order. Its rubric reference says: "Do not read resumes before the rubric exists." The rubric is the list of things the job actually requires, and candidates are measured against it. The reason given for the order is that once the candidates have been seen, the rubric gets written to fit whoever looked good, which is exactly backwards and impossible to defend later. So Priya's first step is settling the rubric, whether it comes from the `job-post-builder` skill, from her job post, or from questions if she has no post. The resumes are read after that.